**Guarding string operations in an Inference hooks verdict server**

Calling a string method on an attachment's text breaks when a user sends an image, because Inference hooks (Claude Enterprise only) represent the image as an `attachment` block with `null` for both `text` and `file_name`. A `null` marks an unknown value in most block fields, so guard them:

```python
if block["type"] == "attachment":  # block: one item of content
    text = block["text"] or ""
```

The fields exempt from this are `type`, the `text` of a `text` block, and a `tool_result` block's `content` and `is_error`.